**Q: Auto mode in Claude Code ended the turn and mentioned the server returning no safety verdict. What happened?**

That behavior belongs to server-side classifier review. In auto mode, a classifier model reviews Claude's actions instead of you, and its decision on an action is called a verdict. Under server-side review, the verdict comes back from the server. If the server's responses repeatedly arrive with no verdict, Claude Code can stop the turn.

This is a different fallback from repeated blocks. When the classifier blocks an action 3 times in a row or 20 times total, auto mode pauses and Claude Code prompts you. With missing server verdicts, the trigger is the repeated absence of a decision, and the turn can stop.